It is the end of the month at a plumbing company. The office manager suspects that messages have slipped past her, some customers haven't paid, and the crew's pay is due with overtime hours and fuel reimbursements. Claude Duet, Anthropic's proactive agent app, covers each of these chores through connectors and plugins in the Claude Marketplace, which link it to business tools. It can find the Gmail and Slack messages she missed and help her reply. It can check Intuit QuickBooks or Stripe for unpaid invoices and draft reminders. It can also prepare and run payroll in Gusto, with hours, bonuses, and reimbursements filled in. Claude Duet drafts and prepares work on its own and is built to check with her before important actions like sending an email, though it won't always ask first.